**I420 (YUV420) plane sizes**

I420, or YUV420, is the planar format of raw video frames in the Zoom Meeting SDK for Windows. The zoom-meeting-sdk-windows skill of the Zoom plugin explains its layout: the Y (brightness) plane is at full resolution and takes width × height bytes, while the U and V planes are each at quarter resolution, (width/2) × (height/2). Added together, the three planes occupy width × height × 1.5 bytes per frame.

```cpp
// Y = full resolution, U/V = quarter resolution each
size_t ySize = width * height;
size_t uvSize = ySize / 4;  // (width/2) * (height/2)
```